**Send to Claude on pages published by Claude Tag**

**Send to Claude** is one of two ways to direct a page comment to Claude; the other is mentioning `@claude` in the comment. Both work because Claude Tag keeps watching a page for comments after publishing it from a Slack channel or a thread in a channel. The user opens the page, starts a comment on the part to change, and sends it. For example:

```text
@claude the churn figure in the summary table is from July. Pull the August number and update the chart to match.
```